**Am I right that outreach-composer still works if I haven't connected my email?**

You are. Without a mail connector, the outreach-composer skill in Anthropic's small-business plugin runs draft-only. Claude is told to produce the copy formatted so that it can be pasted anywhere, and you send it yourself. The skill describes this as "a complete outcome, not a degraded one," and notes that plenty of owners prefer to send from their own client anyway. In draft-only mode the deliverable is the finished wording of the messages, and the sending happens in whichever email client you already use.